A product lead at a classifieds site has a written listing policy and a review queue that grows faster than her moderators can read. She wants automation, but she also needs to show why each listing was turned down.

The Claude Cookbook guide "Content policy enforcement with Claude", published August 13, 2026, builds this kind of content moderation pipeline as a Python notebook. Claude compiles the written policy into deterministic JSON rules. Claude also extracts typed fields from each piece of content, including images. A rule engine that never calls a model then applies the rules to those fields and produces auditable verdicts. The guide runs the same pipeline over three domains and measures it against labeled samples. Its data and policies are synthetic, so she should adopt the pattern and supply her own policy.